A real estate agency's listing-description writer is moving from an older model to Claude Opus 5, and the developer wants to know which lines of the inherited prompt to cut. Three kinds should be deleted.

First, verification steps such as "include a final verification step for any non-trivial task" or "use a subagent to verify." Claude Opus 5 verifies its work unprompted, so these lines cause over-verification, and removing them saves tokens with no loss in quality.

Second, re-check requests such as "double-check your answer" or "re-verify before responding." They add cost without improving results.

Third, if the writer runs with thinking (the model's internal reasoning) disabled, any rule telling the model not to think or not to reason. On Claude Opus 5 with thinking off, that kind of rule increases leakage of internal XML tags into the visible response.